After three hours of debugging firmware in one Claude Code conversation, Noor sees a warning about context running low. She messages her admin asking for a bigger allowance, thinking she has used up her plan.

A context or auto-compact warning is not a usage limit, so there is no allowance to raise. It means the conversation has grown close to the session's auto-compact window, the threshold at which Claude Code summarizes older history to free space.

The remedy is reducing token usage. If Noor is moving to unrelated work, `/clear` starts fresh. If she is staying on the same bug, she can tell Claude what to preserve during summarization:

```text
/compact Focus on code samples and API usage
```

She can run `/usage` to check her current token usage, or configure the status line to display it continuously.